A custom status line that disappears from Claude Code with no message, or `@` autocomplete that returns to the built-in file suggestion, can mean that your own value was silently skipped. Claude Code does this when it reads those features only from managed settings, the ones an organization deploys, and nothing is defined there for the key. The keys involved are `statusLine` and `fileSuggestion`. They get narrowed this way by `allowManagedHooksOnly`, by `disableAllHooks` being `true` outside managed settings after precedence applies, or by `--safe-mode`.